Opus Growth, a plugin in the Claude marketplace, answers questions from the user's own data, according to its listing. The ad platforms it draws on are Google Ads, Meta Ads (Facebook and Instagram), Microsoft Advertising (Bing Ads), TikTok Ads, LinkedIn Ads, ChatGPT Ads, Apple Ads, Snapchat Ads and Reddit Ads. It also draws on Google Analytics 4 (GA4), Google Search Console, Google Tag Manager, Google Business Profile, Google Merchant Center, YouTube and WordPress.